**I do defensive security work for a living. Did that automatically qualify me for Claude Mythos Preview?**

The field matched, but it did not grant access. Anthropic announced Claude Mythos Preview on April 7, 2026 as part of Project Glasswing, and it was made available specifically for defensive cybersecurity work. It was released as a gated research preview, meaning use was restricted rather than open to every Claude API customer, and access was by invitation only. Working in cybersecurity defense put you in the area the preview was intended for, yet an invitation was still the way in under the terms of that announcement.